Cloud sandboxes in Claude Managed Agents are the isolated Linux containers that run an agent's session when its environment is configured with `type: cloud`. An environment is the reusable sandbox configuration that a session references by ID. Cloud sandboxes have beta status on every model. The choice of model makes no difference to that status: a session on `claude-opus-5-6` and a session on `claude-haiku-5-5` both use cloud sandboxes as a beta feature.